**Which columns can I drop when exporting Claude completions?**

*I flatten each chat completion into a CSV row. For Claude, called with an OpenAI SDK, several columns look blank. Will any fill in later, or can I delete them?*

Seven response fields are always empty in Anthropic's OpenAI SDK compatibility layer, so these columns can go:

- `logprobs`
- `service_tier`
- `system_fingerprint`
- `choices[].message.refusal`
- `choices[].message.audio`
- `usage.prompt_tokens_details`
- `usage.completion_tokens_details`

Changing the request won't populate them. The similarly named request fields `logprobs`, `top_logprobs`, `service_tier` and `audio` are ignored by the layer. Keep your columns for the reply text, the finish reason and the three token counts, since `choices[].message.content`, `choices[].finish_reason`, `usage.prompt_tokens`, `usage.completion_tokens` and `usage.total_tokens` are all fully supported.